Dynamic workflows in self-hosted Claude Managed Agents let agents write scripts that run in your server's own process. Those scripts execute outside any sandbox, unlike the shell and file tools that workers run in sandboxes. Workflows are on by default, so reviewing how they run on your server is part of your security responsibilities as the operator.